Printing Claude's answer from a batched request in Java means stepping from the succeeded result to its message, through each content block, and into the text. With `response` as one Message Batches API result in the Anthropic Java SDK:

```java
response.result().succeeded().ifPresent(ok ->
    ok.message().content().forEach(block ->
        block.text().ifPresent(text -> System.out.println(text.text()))));
```

Finding out why a request failed takes two calls with the same name:

```java
response.result().errored().ifPresent(failed ->
    System.out.println(failed.error().error()));
```

The answer string comes from `text.text()`, and the error detail from `failed.error().error()`.